**Response shape: `data` and `next_page`**

`data` and `next_page` are the two top-level fields in a response from List Memory Stores (Amazon Bedrock), a beta Claude API endpoint. `data` is an array of `BetaManagedAgentsBedrockMemoryStoreListItem` objects, one for each memory store on the page. `next_page` is either an opaque cursor string beginning with `page_` (pattern `^page_[A-Za-z0-9_-]+$`) or `null`, which signals that no more results remain.